**"Engineering Lead": a sample lead agent**

"Engineering Lead" is an example agent for Claude Managed Agents (beta) that pairs two pieces of configuration. Its `multiagent` block sets `subagents.predefined_agents`, the list of previously created agents it may delegate to, and that list holds a reviewer and a test writer. Its system prompt then assigns the work:

```text
You coordinate engineering work. Delegate code review to the reviewer agent and test writing to the test agent.
```

Both pieces are set when the agent is defined. The example relies on the `multiagent_20261001` type, which Amazon Bedrock does not offer.